# Questions and Answers: Marius Buleandra's Agent Skills Deep Dive

**What is the session called, and how is it offered?**
Its title is "Agent Skills: Transform Claude from Assistant to Specialized Agent." It is an Anthropic webinar available on demand.

**Who leads it?**
The featured speaker is Marius Buleandra, a former YC founder and a member of the Applied AI team at Anthropic.

**How technical is it?**
Anthropic bills it as a technical deep dive. It examines the architecture behind Agent Skills, the reusable Skills that capture an organization's expertise and unique workflows for Claude. The technical material spans Claude's VM (virtual machine) environment, skill loading and execution patterns.

**Does it show Skills running?**
Yes. The webinar includes live demonstrations, with document creation and custom workflow automation among them.

**Are only ready-made skills shown?**
No. Custom skills are demonstrated in action as well as pre-built ones.

**What result does the webinar claim for repetitive work?**
It claims that tasks taking hours can become 3-minute workflows. The stated way to get there is to encode the organization's expertise into reusable Skills.

**Whose figure is the 3 minutes?**
The figure comes from Anthropic's description of the webinar, where it appears among the learning goals under automating repetitive work.